When an app needs a join token to live stream a Zoom meeting, the relevant API is Get a meeting's join token for live streaming. Two classic OAuth scopes are associated with it, one with an `admin` segment in its name and one without: `meeting_token:read:admin:live_streaming` and `meeting_token:read:live_streaming`. The Zoom plugin for Claude describes both in its OAuth reference with the words "View live streaming meeting token information".